**Our security lead insists every Claude API key dies with its creator's account, so old workspace keys clean themselves up. True?**

That holds for personal keys, but not for legacy workspace keys. A personal key acts as one person and stops working when that person leaves the organization or is removed from it. A workspace key acts as no one, so it keeps working after the people who set it up have left. Archiving the workspace it was created in stops it, and so does disabling or deleting it in the Claude Console.

Moving the integration off the workspace key gives you better security and observability. Depending on where the code runs, the replacement is Workload Identity Federation, CLI sign-in, or a personal or service account key, which is tied to an identity and doesn't outlive its owner.